With limited analyst time, a research director wants to know which rivals to her drug deserve the deepest study.

In the asset-comps skill from Anthropic's anthropics/life-sciences repository, those are Level 1: direct threats, researched exhaustively. For a subject asset (the drug analyzed), Level 1 covers:

- same-target programs still active, at any stage
- target-specific standard of care, meaning marketed competitors with the same mechanism
- Phase III programs, and programs under regulatory review, in the indication
- same target or mechanism class programs ahead of the subject asset
- drugs approved in the indication and in current use that a patient could get instead, whatever their mechanism

Approved biosimilars and generics are counted with their originator, not separately. Older generics that patients usually try first are excluded from Level 1 unless they share the subject asset's target or mechanism.